An engineer at a property-management software company is estimating the work of letting customers use Claude with safety data stored in a bucket outside Anthropic's review. The draft estimate repeats the whole organization setup for each new customer.

That overcounts. With Enterprise Frontier Safeguards (EFS), which keeps safety data in a bucket held by the vendor or the customer, the organization setup happens once. Offering EFS to customers is in beta on Claude Platform and needs Anthropic's approval. The setup has three steps:

1. Accept the terms.
2. Connect your bucket.
3. Create your workspaces.

Two questions then set the rest of the path: whether end users can send open-ended prompts and get open-ended output, and who holds the key and bucket. Amazon Bedrock and Claude Models on Google Cloud (Google managed) have their own setup steps.